There are two keyboard routes out of an interactive Claude Code session, and both take two presses. The first shows a confirmation hint and then exits on a second press within 800ms; that key is `Ctrl+D`, although with text in the prompt it removes the character after the cursor instead. The second route wipes the prompt input on the first press and quits on the next one, provided nothing is running; that key is `Ctrl+C`. If an operation is in progress, `Ctrl+C` is the key that interrupts it.